**Q: My agent reads web pages and emails for me all day. A colleague said someone could plant commands in that content and I'd never notice. How would that even work?**

Your colleague is describing indirect prompt injection, which Anthropic's "Zero Trust for AI Agents" guide calls the more insidious form of prompt injection. Attackers embed malicious instructions in external data sources that an agent processes, and web pages and emails are the guide's own examples. The user never sees the malicious payload, and the agent executes it as if it were a legitimate request.

As for why it works, the guide cites Microsoft Research as confirming that large language models (LLMs) cannot reliably distinguish between informational context and actionable instructions.